A controller at a mid-sized furniture distributor spends the first week of every month closing the books, and she wants to know whether Claude can take on the repetitive accounting work instead of only answering general questions. Her team uses a desktop app, while one analyst prefers the terminal.

Anthropic's Finance & Accounting plugin, published in the GitHub repository anthropics/knowledge-work-plugins, fits both. It is primarily designed for Cowork, Anthropic's agentic desktop application, and it also works in Claude Code. The plugin supports six areas of work: month-end close, journal entry preparation, account reconciliation, financial statement generation, variance analysis and SOX audit support. The controller's staff can use it in Cowork, and the analyst can use the same plugin in Claude Code.